If an Anthropic federation rule matches on a Google service account's email address, the identity token has to include the `email` claim, and its audience has to be the one registered with Anthropic. For Workload Identity Federation (WIF) to the Claude API, the workload controls both when it fetches the signed token from inside Google Cloud. It adds `format=full` for the email, passes the registered `audience`, and sends this request to the metadata server:

```text
GET http://metadata.google.internal/computeMetadata/v1/instance/service-accounts/default/identity?audience=https://api.anthropic.com&format=full
Metadata-Flavor: Google
```